`ant apply` and the SDK's `agents.create()` both define a Claude Managed Agents agent, and the choice between them depends on who looks after the configuration. `ant apply` syncs version-controlled files and is preferred for anything a human maintains. `agents.create()` is the in-code equivalent, intended for cases where agents must be provisioned programmatically. Choosing the SDK route does not change the lifecycle: the call stays out of per-request and per-cron-tick code, and the returned ID is persisted for reuse.